`capabilities.context_management.supported` is the Claude Models API flag for whether a model supports context management. Beside that flag sits a sub-entry, `context_management.compact_20260112`, which can be `None` and therefore needs its own check before use. In the Anthropic Python SDK, `capabilities` itself can also be `None`, so the code below tests at both levels.

```python
m = client.models.retrieve("claude-opus-4-8")
if caps := m.capabilities:
    print(caps.context_management.supported)
    if caps.context_management.compact_20260112 is not None:
        print(caps.context_management.compact_20260112)
```